**Do I really need an iteration cap on a computer use agent?**

*My plan was to loop forever, since Claude stops when it's finished anyway.*

Keep the cap. The agent loop is the cycle in which Claude requests desktop actions and your application runs them and returns the results. It has two exits: Claude replies without asking for any tool, which means the task is complete, or the iteration limit is hit. The example Python loop for the computer use tool sets that limit to 10 by default:

```python
def sampling_loop(model: str, messages: list[MessageParam], max_iterations: int = 10):
```

Every iteration makes an API call, so an endless loop could run up costs you didn't expect. The `max_iterations` limit guards against that outcome.